Create with Claude is the option for building a Claude plugin from scratch. It is reached by selecting Customize > Plugins > Add > Create with Claude, which starts a conversation with a request already filled in. The user then describes the plugin to build. When Claude finishes, it shows the plugin as a file card, and selecting Save plugin adds it to the user's account. Plugins, which are groups of files that teach Claude a specific job, are available on all paid plans.